Rosa builds containers on WSL2 and notices that Claude Code's restricted shell commands can still use her Docker and npm logins. She asks whether something is misconfigured.

Nothing is. Claude Code's Bash sandbox hides a default list of credential locations from sandboxed commands (macOS, Linux, and WSL2, v2.1.341 or later), but credentials for npm, the GitHub CLI, Git over HTTPS, Docker, and Kubernetes stay readable because everyday commands use them.

The list also doesn't cover environment variables, the macOS Keychain, API keys saved in `~/.claude.json`, or credentials stored in other locations. On WSL2, credentials in her Windows profile aren't covered either.

To protect another file or an environment variable, Rosa adds her own entry. For a file, that is a `deny` entry for its path in `sandbox.credentials.files` in `~/.claude/settings.json`.